# Questions and answers: jump hosts with Claude Desktop SSH sessions

A jump host is a machine between your computer and the remote machine. Your computer's `~/.ssh/config` can route through one with `ProxyJump` or `ProxyCommand`.

**Desktop says `Proxy or jump host didn’t connect`. Where is the cause?**
Select **View details** to see what the jump host or `ProxyCommand` printed. `Check the proxy or jump host for <host>` is handled the same way. If the output explains nothing, try the connection in a terminal.

**My jump host, reached through `ProxyCommand`, asks for a password or code. What now?**
Either swap the `ProxyCommand` line for `ProxyJump <jump host>`, or rewrite the command as `ssh -W %h:%p <jump host>`. The rewritten form must say `ssh`, never its absolute path, and options such as `-i` or `-o` go in the jump host's own `Host` entry. The same two fixes answer `Change how you reach <host>’s jump host`.

**What does a complete entry look like?**
This one uses a jump host and a 120-second timeout:

```text
Host devbox
  HostName devbox.internal.example.com
  User alice
  ProxyJump bastion.example.com
  ConnectTimeout 120
```

**Where does `ConnectTimeout` belong?**
It goes in the remote machine's `Host` entry, on your computer. If the connection's **SSH host** field holds `user@hostname`, name that entry `Host hostname`. Place it above any `Host *` entry that also sets `ConnectTimeout`, since the first value that `ssh` finds for a host is the one it uses. Then quit and reopen Desktop.

**Will a larger timeout give me longer for a phone approval?**
Time that a jump host waits for you should be added to `ConnectTimeout`. An approval that the remote machine itself waits for at login must arrive within 75 seconds, whatever the setting.